**A stakeholder wants one more requirement added mid-project. How do I say yes without the project ballooning?**

Attach a trade to it. As a guard against scope creep, the gradual growth of a project beyond its approved spec, the write-spec skill in Anthropic's product-management plugin recommends requiring "that any scope addition comes with a scope removal or timeline extension".

In practice the stakeholder's request can go in, but either something else comes out of scope or the timeline gets longer. The rule answers one of the signs of scope creep that the same skill lists, which is stakeholders adding requirements without removing anything.